**Moving an Agent SDK agent from Docker to Kubernetes**

One container image and one HTTP interface can serve an agent built with the Claude Agent SDK across deployments of increasing operational maturity. A research agent that runs on Docker is carried to Modal and on to Kubernetes with both kept the same. The Claude Cookbook walks through these three tiers in its May 2026 recipe "Hosting your agent".